Debugging a failed Claude API request starts with three values from its JSON error body. The kind of error is in `error.type`, the description is in `error.message`, and the identifier for tracking the call is in `request_id`. Both fields of the `error` object are always included. Code that reads them should tolerate unfamiliar content, because the API versioning policy permits new `type` values and expanded values in these objects.

```python
# body is the parsed JSON error
print(body["error"]["type"], body["error"]["message"], body["request_id"])
```